**I'm new to Managed Agents and want my agent's cloud environment to have restricted network access. We manage everything in Terraform. What do I write?**

Declare an `anthropic_beta_environment` with the Anthropic Terraform provider (`anthropics/anthropic`, currently in beta) and choose `limited` networking:

```hcl
resource "anthropic_beta_environment" "dev" {
  name   = "my-dev-env"
  config = { cloud = { networking = { limited = {} } } }
}
```

Both `cloud` and `limited` are type names written as map keys, which is how this provider expresses typed objects. The empty `limited = {}` is the starting point. Three options can be added: `allowed_hosts`, `allow_package_managers` and `allow_mcp_servers`. Add each one only if the agent's job needs it, and check the resource's Terraform Registry page for the exact arguments.